After a teammate dropped one draft script into a new folder, a weather-data startup's forecast-writing plugin changed classification. No MCP server or CLI was added.

The folder was `workflows/` at the plugin's root. For the `reach` field in the Plugins API (Claude Enterprise), certain files count as declarations on their own:

```
monitors/monitors.json   a monitor
.lsp.json (at the root)  an LSP server
workflows/ (at the root) any file inside is a workflow
```

A monitor is a background command that keeps running during a session, LSP stands for Language Server Protocol, and a workflow is a script that Claude Code can run. Any one of them makes a version `privileged` unless it is already `remote`, the value for versions that declare an MCP server, a CLI, or something that counts as one.